A timer on every command an agent runs gives an application what it needs to shorten slow Claude Opus 5.6 tasks. Each time a build, test, or script passes 15 seconds, the application adds a system message asking the model to make slow commands finish sooner, with at most one such message per minute. Earlier messages of this kind stay in the conversation history and are not removed. The message is the slow-command reminder, recognizable by its first words, "One of your commands was slow."